# Narrowing down "Authorization with the MCP server failed"

Claude shows this message on claude.ai or in the desktop app when an MCP server used as a connector fails to authorize, usually after the OAuth flow has already started. Six causes are the most common. Match your setup to a row to decide what to examine first.

| Your situation | Likely cause | What to examine |
|---|---|---|
| A third-party identity provider signs your tokens | Issuer mismatch | The `issuer` in your authorization server metadata must match the issuer that signs the tokens. A different advertised URL can make validation fail. |
| Your MCP server checks who a token is for | Audience mismatch | Compare the token's `aud` with the canonical server URL that Claude sends as `resource`. |
| The flow stops at the token endpoint | PKCE not supported | Every authorization request from Claude has a `code_challenge` with `code_challenge_method=S256`, so the authorization server must implement S256 PKCE. |
| The trouble involves an expired refresh token | Refresh failure | Return RFC 6749-compliant error codes when a refresh token expires. |
| Tokens are issued, but late | Slow token endpoint | Claude waits up to 10 seconds for `/token`. With no response bytes in that window, the flow fails even if the token is eventually issued. |
| The registered URL forwards to another hostname | Redirect | Claude drops the `Authorization` header while following the redirect, and the target returns `401`. |

Two rows need a follow-up. For PKCE, a protection for the authorization code exchange, the MCP authorization spec also requires the authorization server to advertise `"code_challenge_methods_supported": ["S256"]`, which lets spec-compliant clients confirm support before they begin. For latency, measure end to end, counting any proxy or gateway in front of the token handler.